**Q: We finished our market research and competitor map during the idea phase. Can we file it away and move on?**

Not permanently. Anthropic's Founder's Playbook states that the market research and competitive mapping work "isn't a one-time exercise." Its reasoning is that founders keep making discoveries and changing their thinking through the later MVP and Launch stages. The trigger for redoing the work is a change in the hypothesis: whenever it evolves, repeat the exercises. Those exercises include having Claude map competitors by tier, having Claude Cowork synthesize competitor reviews, building market-size models, and assessing external trends, and the guide treats all of them as work to revisit after the Idea stage ends.